An infrastructure engineer routes her company's Claude Code traffic through an internal proxy by setting `ANTHROPIC_BASE_URL`. Another department uses Amazon Bedrock. She asks whether either group needs a particular plan for actions to be checked upstream instead of from each laptop.

No particular plan is needed. The feature is server-side classifier review, in which Claude Code's auto mode asks the server to check actions within the session's model requests. Claude Code v2.1.278 or later asks by default, whatever the plan, on Claude Platform on AWS, Amazon Bedrock, Google Cloud's Agent Platform, and Microsoft Foundry, and whenever `ANTHROPIC_BASE_URL` points at an LLM gateway or proxy.

A signed-in Claude apps gateway session has a higher minimum, v2.1.280 or later. Asking is not the same as being reviewed, since a proxy that drops the review request or results can block it.